`skills="all"` combined with `setting_sources=["user", "project"]` enables all user and project skills in the Python Claude Agent SDK. The setting sources tell the SDK where on the filesystem to discover skills, and the `skills` value lets the main agent invoke all of them. The TypeScript equivalents are `skills: "all"` and `settingSources: ["user", "project"]`, with `allowedTools` in place of `allowed_tools`.

```python
from claude_agent_sdk import ClaudeAgentOptions

options = ClaudeAgentOptions(
    setting_sources=["user", "project"],
    skills="all",
    allowed_tools=["Read", "Grep", "Glob"],
)
```